**Q: If Claude Code runs in a self-hosted environment, nothing gets sent to Anthropic, right?**

That is mistaken. In Claude Code self-hosted environments, announced in public beta on August 6, 2026, some data stays put and some does not. Repository checkouts, build artifacts, secrets and any files a session creates or modifies all stay on infrastructure the organization provisions. The conversation itself is sent to Anthropic for inference. That includes prompts, responses and tool results, and tool results can include code that Claude reads. The session transcript is also stored, so that a session can be picked up from any surface.